**The client builds fine, then every call comes back 403. Where do I look first on Claude Platform on AWS?**

Look in two places. First, compare your `workspace_id` (or `ANTHROPIC_AWS_WORKSPACE_ID`) against the workspace you intend to use, because the value may be wrong. Second, check the IAM permissions of the principal, meaning the AWS identity making the call, for a missing IAM action. Anthropic's IAM actions reference for Claude Platform on AWS lists the actions.

The status code itself narrows the search. A 403 tells you the request reached the server. It also rules out an absent region or workspace ID, since either omission makes the SDK client throw during construction, with no request sent at all.